**A skip list that is too long**

A podcast network's incident script skips anyone who looks senior, on the assumption that such accounts are protected. The list includes a freelance producer who runs her own company's Claude account.

Nearly all of that list can go. On the Claude Enterprise Admin API, a key with the `write:members` scope can use the beta request `POST /v1/organizations/users/{user_id}/sign_out` on everyone except this organization's primary owner. Owners are included, as are members with the `membership_admin` role and members whose custom roles include the permission to manage owners. Owners and the primary owner have the same reach with the **Sign out everywhere** action on the Members page.

The producer can be signed out too. Only her role in the network's organization counts, so being primary owner of a different organization doesn't exempt her. The one entry that must stay is the network's own primary owner.